# How to install a Claude Enterprise MCP tunnel with Helm

An MCP tunnel in Claude Enterprise runs as a tunnel stack on your Kubernetes cluster, deployed from a Helm chart. This procedure uses Helm 3.19 or later in bash or zsh. It assumes that `values.yaml` and the certificate Secrets are ready and that you have verified a chart version and digest.

**1. Render the chart.** Change to the directory that contains `values.yaml`, and write the manifests to a file.

```bash
helm template mcp-tunnel \
  oci://us-docker.pkg.dev/anthropic-public-registry/charts/tunnel:<chart-version>@<chart-digest> \
  -n mcp-tunnel \
  -f values.yaml > rendered.yaml
```

**2. Read the result.** Go through `rendered.yaml` and confirm that every `image` carries a digest that you verified. One difference is expected: if you built an image on top of a verified one to work with a forward proxy, that image shows your own digest.

**3. Install and wait for the rollout.** The release name must keep `mcp-tunnel` in it.

```bash
helm install mcp-tunnel \
  oci://us-docker.pkg.dev/anthropic-public-registry/charts/tunnel:<chart-version>@<chart-digest> \
  -n mcp-tunnel \
  -f values.yaml &&
  kubectl -n mcp-tunnel rollout status deployment/mcp-tunnel
```

When a script fills in the digest, have it stop if the value is empty. Helm otherwise installs whatever chart the registry serves. In bash, this line exits a script when the variable is empty or unset:

```bash
: "${CHART_DIGEST:?chart digest is empty}"
```

**4. Write down what you deployed.** Store the chart version and digest next to `values.yaml`. Every later change to the install requires both of them.